The `400` error with code `credential_auth_required` in the Claude Tag API (beta, Claude Enterprise organizations only) means a Bundle credential update needed the secret and didn't include it. Two kinds of update trigger it. One lets the credential match requests that it didn't match earlier, for example through an added or replaced host. The other alters a setting inside `auth`, with `scope` and `token_endpoint` as examples. Resend the update with the credential type's secret in `auth`.